Before switching prompts, the team behind a math homework helper wants to run 8,000 test questions through Claude and compare the scores. The results are needed for next week's planning meeting, and the testing budget is small.

That profile matches the Message Batches API, which processes large volumes of Messages requests asynchronously at 50 percent lower cost. It is meant for bulk work where immediate responses are not required and cost efficiency matters. Large-scale evaluations with thousands of test cases are one typical use. Others include moderating user-generated content, generating insights or summaries for large datasets, and bulk content generation such as product descriptions or article summaries. The live chat where a student waits for an answer is a different case: it needs an immediate response, so it stays on ordinary Messages API calls.